**A toggle for thinking text**

A "show thinking" switch in an app built on the Claude Messages API can flip between requests, and it has no influence on billing, on the signature or on what Claude generates. The switch maps to the `display` field of the `thinking` object, which only selects the text inside thinking blocks. For the on position, send:

```json
"thinking": {"type": "adaptive", "display": "summarized"}
```

For off, use `"omitted"`. The remaining values, `"updates"` and `"titles"`, each need a beta header.